**`/telegram:access pair` in the Claude Code Telegram plugin**

`/telegram:access pair` completes pairing for Anthropic's Telegram plugin. With Claude Code running, the user sends the bot a direct message (DM) on Telegram and receives a 6-character pairing code, then enters it in the Claude Code session:

```
/telegram:access pair <code>
```

The user's next DM reaches the assistant. Pairing handles the user-ID lookup, so the user never touches numeric IDs. Unlike Discord, Telegram has no server invite step, because its bots accept DMs immediately.